An engineering lead at a startup is studying how other companies have put a language model inside an app-building product. His questions are practical: which model did they choose, and what work did it take on?

Anthropic's case study of Lazy AI answers both. Lazy AI, a platform for building web apps through conversational prompts, integrated Claude 3.5 Sonnet, drawing on that model's capabilities for coding tasks. The integration allowed Lazy AI to do three things:

- Generate full-stack web apps from user prompts
- Automate cloud deployment processes
- Improve code quality and reduce errors

A full-stack app covers both the part users see and the server side behind it. For the engineering lead, the list shows that Lazy AI's use of Claude 3.5 Sonnet extended from writing the application to getting it deployed.